**Q: Is the IP allowlist reachable with a Console Admin API key, and are those endpoints generally available?**

It's reachable for reading, and the endpoints are in beta. A Console Admin API key, the organization-owned secret that starts with `sk-ant-admin01-`, can read the IP allowlist of the Claude Console organization it was created in through Admin API endpoints. You don't select a permission for this, because Console Admin API keys have no scopes to choose.

If you don't have a key yet, someone with the admin role in the organization creates it at `platform.claude.com/keys/admin-keys`. On Claude Platform on AWS or Claude Models on Google Cloud (Anthropic managed), that platform's credentials replace Admin API keys.